**curl call for Get project document content**

The curl pattern for the Get project document content endpoint, part of the Claude API's Compliance API, retrieves one project document. `$DOCUMENT_ID` holds the document's ID and `$ANTHROPIC_COMPLIANCE_API_KEY` holds the compliance API key. Two headers are sent: `anthropic-version` set to `2026-10-21`, and `Authorization` with a bearer token.

```bash
curl https://api.anthropic.com/v1/compliance/apps/projects/documents/$DOCUMENT_ID \
    -H 'anthropic-version: 2026-10-21' \
    -H "Authorization: Bearer $ANTHROPIC_COMPLIANCE_API_KEY"
```